# Briefing for Administrators: Access and Scope of the Bronto Connector

**Subject.** The Bronto connector links Claude to Bronto, which calls itself an observability data platform built for petabyte scale. Bronto claims sub-second search over 12 months of always-hot retention, and says there is no rehydration step and no wait on archives. This briefing covers how people sign in and what the connector exposes.

**Sign-in.** Users authenticate with the Bronto login they already have. Three methods are named: OAuth, SSO and Google Social. Administrators control which of those login methods are permitted for MCP access, MCP being the Model Context Protocol through which the connector is reached.

**Region.** Each user connects the endpoint for their data region. The two regions are EU and US.

**Tool surface.** A tool is a named operation that Claude can call through the connector. Bronto's listing in the Claude marketplace shows 16 of them. Two begin with `create`: `create_monitor` and `create_saved_search`. Nine begin with `get`: `get_all_datasets_keys`, `get_coverage`, `get_datasets`, `get_datasets_by_name`, `get_error_summary`, `get_key_values`, `get_keys`, `get_saved_searches` and `get_usage`. The remaining five are `run_saved_search`, `search_logs`, `search_monitors`, `timeseries` and `validate_monitors`.

**Points to settle before rollout.** An administrator decides which of OAuth, SSO and Google Social to allow for MCP access. Users should know whether their Bronto data region is EU or US so that they connect the matching endpoint.